A productive first experience for developers was the shared result at two companies that Anthropic described on May 14, 2026. One had a whole team managing AI coding tools that put infrastructure in place ahead of launch; the other had a couple of engineers who prepared plugins and MCPs (connections to external tools and data) for day one. Anthropic found that the fastest-spreading deployments made this kind of investment before opening broad access, with a small team or even one person fitting the tool to existing workflows. The tool being rolled out was Claude Code.